A marketing analyst is halfway through a long task in Cowork, in a session that runs in the cloud. She remembers a reporting plugin she had switched off for her claude.ai account, turns it back on, and wonders whether she has to abandon her work and begin again.

Starting over isn't the first step. A plugin enabled on a claude.ai account loads in Cowork as a synced plugin, and when you turn one on or off for your account during a cloud Cowork session, you should keep working in that same session. Send a few more messages and see whether the change has arrived. If nothing is different after those messages, start a new session. The same procedure holds when she turns a plugin off partway through.